**The `tool.check` event in Claude Code mods**

A Claude Code mod reacts to events through hooks, which are functions registered with `on(eventName, handler)`. Each hook receives the mods API as `$`, the event as `e`, and the next handler in the chain as `next`. The event called `tool.check` is the point where Claude Code decides whether a tool call may run, so a mod handles it to approve or refuse a call before the user is asked.

Its position in the sequence is fixed. The `PreToolUse` hooks run first, and `tool.check` fires after them. The permission prompt, auto mode's classifier, or a `PermissionRequest` hook comes later.

Inside the hook, `await next(e)` resolves to the decision Claude Code reached by itself. That decision is an object whose `decision` field holds `allow`, `ask`, or `deny`. The user sees no permission prompt while `next(e)` runs, so a hook can read the decision and then choose what to do about it.

The hook's return value settles the matter in one of two ways. Returning what `await next(e)` produced leaves the decision alone. Returning an object of the hook's own, such as `{ decision: 'allow' }` or `{ decision: 'deny', reason }`, decides the call. A hook can return `ask` as well.

Two limits apply to that power. In plan mode, when the call isn't read-only, as with a file edit, the hook can tighten the decision that `next(e)` returned but can't loosen it. In addition, there are some permission rules and `PreToolUse` hook decisions that a hook's `allow` can't replace.